Years ago, a news aggregator wired up headline generation in Java using Claude's older prompt-completion interface, and nobody has touched it since. Now the team is upgrading its SDK to move to Claude API version `2026-10-21`, and those calls have nothing to bind to.

The interface in question is the legacy Text Completions API. With the move to `2026-10-21`, it is removed from the TypeScript, Go, Java, and Ruby SDKs and from the `ant` CLI. Newer models and features don't support it either. The headline code should be rewritten against the Messages API, which takes a list of `messages`. A raw request to `https://api.anthropic.com/v1/messages` has this body:

```json
{
  "model": "claude-opus-5-6",
  "max_tokens": 1024,
  "messages": [{"role": "user", "content": "Hello, Claude"}]
}
```